An investment banking associate wrote a one-line summary for a new Claude capability that says only what topic it covers. A teammate asks how Claude is supposed to know which requests call for it.

The answer lies in the `description` field. According to the skill-creator skill in Anthropic's financial-services repository, every skill has a SKILL.md file that opens with YAML frontmatter, and the `description` there is the primary triggering mechanism for the skill. It helps Claude understand when to use the skill. For that reason the guide says to include two things in it: what the skill does, and the specific triggers or contexts for when to use it. The associate's topic-only line should be rewritten to state the skill's function and then name the situations in which Claude should use it.